A tool on a Model Context Protocol (MCP) server sometimes needs to talk to the client before it returns, for instance to log a step or report how far it has come. In the Python MCP SDK, the object that makes this possible is the `Context` argument. The tool function declares it as a parameter and the object is supplied automatically:

```python
async def research(
    topic: str = Field(description="Topic to research"),
    *,
    context: Context
):
    await context.info("About to do research...")
```

Log messages and progress updates both travel through methods on this object during execution.